**Why does my session still show `running` after the interrupt? I want to archive it. We're on the Google Cloud platform.**

An open workflow run is what to check. On Claude Models on Google Cloud (Anthropic managed), a Claude Managed Agents (beta) session goes `idle` after a `user.interrupt` event unless a workflow run keeps it `running`, and an interrupt doesn't end any workflow run.

Send a `user.message` that asks the agent to stop its open runs; some tool calls may need to be canceled first. Then wait for `idle`, because a running session can be neither archived nor deleted. Archiving preserves the history and blocks new events. Deleting is permanent and removes the record, the events and the sandbox.